# Design note: what bounds the lifetime of Claude for M365 local data

Administrators planning a Claude for M365 deployment should know which controls limit how long data stays on a device.

## No administrator setting

The add-in offers no administrator-configurable retention window, and it does not inherit custom data retention settings configured for the organization. Local data does not expire by age, with the sensitivity label list as the exception. Where policy requires a retention limit, the practical control sits outside the add-in, in the device profile lifecycle. Roaming-profile cleanup and reimaging are two examples.

## User action

Each user can clear saved conversations with "Delete all" under "Chat history" in the add-in's settings. It applies to that user in that Office app and starts a new chat. In Claude for Outlook it also erases what Claude has learned about the user's writing.

## End of a sign-in, Outlook only

Claude for Outlook data is deleted by two events: a sign-out, and an account switch, in which a different Claude account opens Claude for Outlook and selects "Delete and continue". Which events count depends on the deployment.

| Deployment | Events that delete Outlook data |
| - | - |
| Claude account sign-in | Sign-out and account switch |
| Third-party platform connection (your own Vertex AI, Bedrock, Azure, or gateway endpoint) | Sign-out only |
| Third-party platform managed from the Enterprise Admin Console | Both, for the organization's members |
| Claude for Government | Sign-out only |

Revoking a Claude account sign-in is not a way to clear a device. When a sign-in is revoked, expires, or ends on a network failure, the Outlook data remains until one of the two events occurs.